**Read-only attributes of `anthropic_workspace`**

The `anthropic_workspace` data source in the Anthropic Terraform provider has ten read-only attributes that describe a Workspace:

- `archived_at`
- `compartment_id`
- `created_at`
- `data_residency`
- `display_color`
- `external_key_id`
- `id`
- `name`
- `tags`
- `user_profile_id`

Eight of them are Strings. The two exceptions are `tags`, which is a Map of String, and `data_residency`, which is a nested set of attributes with its own schema.